Priya maintains a fork of the email-agent demo from the anthropics/claude-agent-sdk-demos repository. Her listener, a TypeScript script that runs when mail arrives, spots shipping notices and writes them to a JSON file on disk. Her actions can't see that file without extra glue, and nothing in the chat interface shows its contents.

The demo's UI State and Components Specification proposes a better home for this data. UI state is persistent, structured data kept in the database and rendered by React components in the chat. The specification adds a `uiState` object to `ListenerContext`, the object handed to every listener handler, and its operations match the ones `ActionContext` offers to actions. Under this design Priya's listener would read and write a record by its state ID through `context.uiState`, and an action using that same ID would be working with the same data.